A hook that makes an HTTP request from Claude Code can take a header value, such as a bearer token, from an environment variable:

```
Authorization: Bearer $HOOK_TOKEN
```

This substitution is not open to every variable in the environment. An HTTP hook gets a variable's value into a header only when the hook itself lists that variable. The per-hook list where `HOOK_TOKEN` has to be named is `allowedEnvVars`.